**Q: New to this. I'm helping set up Claude Tag and typed `@Claude connect` in Slack, but got "Only Slack workspace admins (or Enterprise Grid org admins) can link this workspace to a Claude organization…" and no code. What did I do wrong?**

The command was right, but your Slack role doesn't permit it. `@Claude connect` returns a pairing code, which links the Slack workspace to a Claude organization, and Claude issues that code only to a Slack workspace admin or an Enterprise Grid org admin. Anyone else receives the message you saw. Ask someone who holds one of those two Slack roles to send it:

```
@Claude connect
```